**Temper in Datadog's Dark Factory for Helix**

A *dark factory* is a software process in which agents keep working with no humans on the virtual factory floor. Anthropic's July 21, 2026 article on Datadog credits Simon Willison with popularizing the term. Datadog applies the idea to Helix, its Kafka-comparable streaming service, using Temper, a kernel that verifies agent-written specifications and deploys the systems they describe.

Within the Helix dark factory, Temper does three jobs:

1. **Agent control plane.** For managed agents, it covers sessions, roles, work queues and lifecycle.
2. **Tool-builder layer.** Agents use small Temper apps to bridge software development lifecycle (SDLC) tooling such as Git, CI and deployment.
3. **Helix control API.** It is the lifecycle surface around the data plane that exercises the workload.

Sesh Nalla, VP of engineering at Datadog, said the surprise was that Temper "started to feel more general than agent infrastructure." In his words, "A lot of software, if you squint, is just control logic around database APIs: state, policies around mutation, lifecycle transitions, integrations with external systems." He said Temper could be universal in the sense that it can be applied to any software with that shape.

That description invites an obvious question: why not build an ordinary CRUD (create, read, update, delete) app? Nalla grants that Claude Code can build one in TypeScript or Python very well. His objection concerns where the control logic ends up. In a normal CRUD app it is spread over routes, database constraints, service code, background jobs and documentation. Such an app may have good tests and coverage, yet its operational mode, which generally takes the form of a state machine, remains implicit in the codebase.